**Q: New to vaults here. I updated a credential with the Claude API and the JSON has two long IDs. Which one is the credential and which one is the vault?**

Go by the field names first. In the object returned by the beta Update a Credential endpoint (`POST /v1/vaults/{vault_id}/credentials/{credential_id}`, header `anthropic-beta: managed-agents-2026-04-01`), `id` identifies the credential, and `vault_id` identifies the vault that contains it.

The prefixes in the example response tell them apart as well. The credential's `id` begins with `vcrd_`, as in `vcrd_011CZkZEMt8gZan2iYPQfSkw`, while the `vault_id` begins with `vlt_`, as in `vlt_011CZkZDLs7fYzm1hXNPeRjv`.

The object also labels itself with the top-level field `"type": "vault_credential"`. Don't confuse that with the `type` nested inside `auth`, which names the kind of credential, for example `"static_bearer"`.